**Reload** shows the newest version of a web page opened from a Cowork project's **Files** or from Claude's message, discarding whatever the user did in the page. This applies where the organization deploys Claude Desktop with its own model provider and has turned on the project coordinator. Normally the new version appears by itself when Claude changes the page. After the user has clicked in it, the page stays, perhaps marked **Out of date**, until Claude is done or awaiting an answer and the user clicks or types in the message box. If the user typed in the page, the old version stays with that text.